A QA engineer sees a success message after healthcare benchmarks were uploaded as a new version of her team's custom skill for Claude, a package of company expertise. She wants evidence that the addition actually works.

The check is a prompt that exercises the new capability. The Claude Cookbook custom skills notebook, written in Python with `claude-sonnet-5-5` as its default `MODEL`, calls its own `test_skill` helper with the unchanged skill ID:

```python
response = test_skill(client, financial_skill_id, healthcare_test_prompt, MODEL)
for content in response.content:
    if content.type == "text":
        print(content.text)
```

`healthcare_test_prompt` gives the financials of MedTech Solutions, a healthcare company, including $800M revenue, $160M net income and a $75 share price. It asks for key ratios and healthcare-specific analysis using the healthcare benchmarks. She reads the printed `text` blocks to confirm that those benchmarks were applied.